Two partners in a small IT support business disagree. One says their biggest invoice total marks their best client. The other points out that the client was slow to pay and has since gone.

The Ideal Customer Profile guide in the lead-finder skill, part of Anthropic's Small Business plugin, addresses this with a hypothetical comparison. An Ideal Customer Profile describes the customers a business should seek more of, and the skill ranks existing customers by value to build it. The guide says that a USD 40,000 customer who takes 70 days to pay and left after a year is not better than a USD 22,000 customer in year four who pays in 12 days. The ranking follows this formula:

```
value = total revenue x tenure in years, discounted for slow payment
```

Staying longer and paying faster both count, so the larger total does not win automatically.